A mistyped project ID isn't caught up front by the Anthropic Terraform provider on Claude Managed Agents on Amazon Bedrock, because the provider doesn't verify that the project exists. Creating the project is outside what the provider does, and so is creating IAM roles. The ID you supply starts with `proj_`, or you can use the project `default`, which also applies when you supply nothing. Despite its name, the argument that holds the project under `platform = "bedrock"` is `workspace_id`.

```hcl
provider "anthropic" {
  platform       = "bedrock"
  aws_region     = "us-east-1"
  aws_account_id = "123456789012"
  workspace_id   = "proj_01AbCdEf23GhIj"
}
```